Before switching on maps for a logistics company's Claude Enterprise organization, Daniel, its Primary Owner, drafts a short note for staff. A dispatcher has already asked him whether getting a forecast or a map from Claude tells Google where she is.

His answer needs two parts. When Claude shows maps or weather content, which is powered by Google Maps, Google receives the user's IP address so that it can return relevant results. Location data is treated differently: Google receives it only if that user has consented. Daniel can add that prompts aren't passed along, because Claude turns queries into generic search requests, and that whatever Google receives is subject to Google's privacy policy. Maps are off by default on Enterprise plans, so he enables them in Organization settings > Capabilities.